**I've been building on Claude for a while. Which talks by Anthropic's own people were recorded at Code with Claude San Francisco?**

The recorded Anthropic talks from Code with Claude San Francisco on May 6, 2026 included these five. Dickson Tsai presented "What's new in Claude Code," and Mahesh Murag presented "Memory and dreaming for self-learning agents." Lucas Gonzalez gave "The expanding toolkit," while Jess Yan and Lance Martin shared "How to get to production faster with Claude Managed Agents." A live coding session with Boris Cherny and Jarred Sumner was recorded as well. All of these speakers are listed as Anthropic staff, and their sessions are part of the event's 19 recordings.